**Need a full Claude Code managed settings example: our marketplace sits in a folder on each machine, and our guard plugin's mods should run before users' mods.**

This `managed-settings.json` does it in three keys:

```json
{
  "extraKnownMarketplaces": {
    "acme-tools": {
      "source": { "source": "directory", "path": "/opt/acme/claude-plugins" }
    }
  },
  "enabledPlugins": { "acme-guard@acme-tools": true },
  "prependPlugins": ["acme-guard@acme-tools", "sec-default@builtin"]
}
```

`extraKnownMarketplaces` registers the `acme-tools` marketplace from the local directory `/opt/acme/claude-plugins`. `enabledPlugins` turns on `acme-guard` from that marketplace. `prependPlugins` runs the listed plugins' mods, in order, ahead of every mod a user installs. The second entry, `sec-default@builtin`, keeps the built-in guard, which has to be named whenever `prependPlugins` is set in managed settings. Claude Code skips ids whose plugin doesn't count as your organization's.